On a Gateway connection in Claude Desktop, a Code turn in Auto mode may sit for five minutes offering Continue and then end, which happens when the safety check returns no result. The turn fails outright when the gateway answers the check's requests with a 401 or 404. Both outcomes come from the gateway's provider performing Auto mode's safety check, with session details included in the requests. That became the default through a breaking change in version 6.28899.2 on 2026-11-19, which treated an unset `inferenceGatewayAutoModeServerChecks` as on.